On an online store's template editor, a merchant asks Claude to change one button label. The phrase "Buy now" appears three times in the HTML, and the developer's handler quietly rewrites all three.

The edit came through `str_replace`, a command of the Claude API text editor tool (`str_replace_based_edit_tool`) that swaps the text in `old_str` for the text in `new_str`. Replacements should hit exactly one location, to avoid unintended edits. When `old_str` matches several places, the application should return an error in a `user` message, stating the match count and asking for more surrounding context:

```json
{
  "type": "tool_result",
  "tool_use_id": "toolu_01A09q90qw90lq917835lq9",
  "content": "Error: Found 3 matches for replacement text. Please provide more context to make a unique match.",
  "is_error": true
}
```

The `tool_use_id` value comes from the `tool_use` block in which Claude requested the replacement.